**Q: Claude Code won't take my network share as a working directory. The server is definitely up. Does it even check whether the share is reachable?**

It doesn't check, and that is deliberate. Claude Code doesn't add network paths as working directories, and it turns them down without looking them up first. The reason is that a lookup of a network path can contact the host named in the path. On Windows, that contact can send your credentials to the host. Since the lookup itself carries the risk, Claude Code skips it, so a path such as `\\server\share` is refused whether or not the server is online.